A site reliability engineer keeps the team's automation scripts for hosted Claude Code sessions on a network mount that sometimes stalls. On a bad morning for the file server, one runner never comes up, and a session on another fails to start.

The mount is a plausible cause. Claude Code 2.1.345 (December 10, 2026) made a breaking change for self-hosted runners started with `--hooks-dir`, the flag that names a folder of hooks. The runner or a session can now fail to start if that folder hangs or errors for 60 seconds. The engineer should check whether the folder passed to `--hooks-dir` was unresponsive or returning errors for that long. If it was, the folder needs to sit on storage that answers reliably within the 60 seconds.